**My headless agent sessions sit idle with background commands still running, and the machine sometimes gets very short on memory. Can the session stop those commands by itself?**

It can if you opt in. Claude Agent SDK for TypeScript 0.3.340 added `CLAUDE_CODE_ENABLE_BG_SHELL_PRESSURE_REAP`. With it set, an idle headless session stops its background commands when memory runs critically low.

All the conditions matter: `CLAUDE_CODE_ENABLE_BG_SHELL_PRESSURE_REAP` has to be set, the session has to be headless and idle, and memory has to be critically low. Before setting it, consider whether your background commands can tolerate being stopped under those conditions.